Priya leads a small engineering team at a logistics company. Three new hires will soon write software that calls Claude, and her onboarding material is a scattered list of bookmarks. She wants one ordered curriculum to hand them.

Claude Academy, at academy.claude.com, has a course for this called "Building with the Claude API". It runs from first access to the API through to agents. Its sections, in order, are:

1. Accessing Claude with the API
2. Prompt evaluation
3. Prompt engineering techniques
4. Tool use with Claude
5. RAG and Agentic Search (RAG stands for Retrieval Augmented Generation)
6. Features of Claude
7. Model Context Protocol
8. Anthropic apps - Claude Code and computer use
9. Agents and workflows
10. Final assessment

Priya can send the new hires to Courses on Claude Academy and ask them to work through these ten sections in order.